`[CPT_CODES]` and `[ICD10_CODES]` are placeholders in letter templates for the Prior Authorization Review skill (anthropics/healthcare repository). The first is replaced with CPT/HCPCS procedure codes and the second with diagnosis codes, each as a comma-separated list. Two more placeholders refer to the coverage policy: `[POLICY_ID]` supplies its identifier and `[POLICY_TITLE]` its title. Date placeholders, including `[DATE]` for the current date and `[DOB]` for the date of birth, are written as MM/DD/YYYY.